**Availability of the Hardware Buddy BLE API**

The Hardware Buddy BLE API, through which the Claude desktop apps talk to maker devices over Bluetooth LE, is only available when those apps are in developer mode. Developer mode is turned on through **Help → Troubleshooting → Enable Developer Mode**. The API is intended for makers and developers, and it isn't an officially supported product feature.